"Make me a practice tracker" was all a piano teacher typed into Claude. She had a polished, elegant design in her head, the kind she would be proud to show her students, but she never said so.

Claude can build interactive apps directly in conversation, and when the goal is a more sophisticated design, direction about the aesthetic produces dramatically better results. She should add that direction to her request by saying how the app ought to look and feel. For instance: "This should look like a world-class iOS app. Keep the graphic design clean and intentional, and make the typography, spacing and hierarchy feel thought through." With a visual standard stated alongside the features, Claude has a target to style the app against.